An elevator-service company's developer is following a colleague's notes to connect a fault-log summarizer on Azure to Claude. The notes create a directory entry and stop there, saying nothing of its address or of which token format it should produce.

For Workload Identity Federation with Microsoft Entra ID, one Azure CLI command sets both on the app registration that represents the Claude API audience:

```bash
az ad app update --id "$APP_ID" \
  --identifier-uris "api://$APP_ID" \
  --set api.requestedAccessTokenVersion=2
```

Here `APP_ID` is the registration's `appId`. The `--identifier-uris` flag assigns the `api://<APP_ID>` identifier URI, and `api.requestedAccessTokenVersion=2` makes Entra issue v2.0 tokens for this audience. Anthropic's Entra setup assumes v2.0.

Had the developer reused an existing registration, it might emit v1.0 tokens, whose claim names and values differ. The `ver` claim of a decoded token shows which version is being issued.